**Pressing the left arrow just after attaching on Windows**

On Windows, a left-arrow press that lands roughly half a second or less after attaching to a Claude Code background session does not detach straight away. Version 2.1.218 made Claude Code treat such an early `←` as uncertain and wait for a second press before leaving the conversation. Background sessions are managed through agent view, which is in research preview and may change its shortcuts. The text shown after the first press is `Ambiguous ←, press again to detach`.